Did sales reps stop pulling CRM data through Claude? A furniture wholesaler's developer sees connector figures from the Claude Enterprise Analytics API jump around after November 20, 2026.

That day's session change for Chat and Cowork unified reached chats gradually. In List User Activity, `connectors_used_count` and `distinct_connectors_used_count` in most chats split as messages did: `chat` before the day's session started, `sessions` after. Each total across both objects could rise or fall. In Get Connector Usage, `individual_auth_distinct_user_count` and `managed_auth_distinct_user_count` could omit some users of affected chats and drop. Other connector, skill, and plugin usage counts could move either way.

A fix reported on November 23, 2026 restored most omitted users for most organizations, for data from November 19, 2026 (UTC) onward, so those days are worth pulling again.